# How an Admin Sets Up Enterprise-Managed Authorization in Claude

Enterprise-managed authorization, which Anthropic announced on June 18, 2026, routes access to Claude's Model Context Protocol (MCP) connectors through an organization's identity provider (IdP). A connector supplies Claude with context from a tool the team uses. The setup and the main admin controls are as follows.

1. **Connect the identity provider to Claude.** Okta was the supported IdP at launch.
2. **Choose which MCP connectors to enable for the organization.** When an employee logs in, their connectors are already there.
3. **Scope access by group.** MCP access management follows the workflow that governs the rest of the stack: provision once, scope by group, and manage revocation through the IdP.
4. **Consider shorter access token lifetimes.** Anthropic says that checking access with the IdP is frictionless, so admins can shorten lifetimes without impacting productivity. When someone is deprovisioned, their connector access then expires fast and does not linger on an old token.
5. **Decide whether a connector must be IdP-only.** An admin can require that a connector only ever connects through the IdP. This keeps work and personal use separated and prevents someone from accidentally linking a personal account to a work tool.

According to Anthropic, running access through the identity provider the organization already trusts places connectors under the same security and access controls as everything else, so they are not a separate surface to monitor.